**New to the Claude API here. What does the response look like when I list Workspaces, and how do I know if I've seen everything?**

A response from List Workspaces (`GET /v1/organizations/workspaces`) has four top-level fields:

- `data` is an array of Workspace objects, the contents of the current page.
- `first_id` is the first ID in `data`, or null.
- `last_id` is the last ID in `data`, or null.
- `has_more` is a boolean that indicates whether more results exist in the requested page direction.

`has_more` answers your second question. Note the word "direction": it refers to the way you are paging. When you move forward with `after_id`, it tells you whether later results remain, and when you move backward with `before_id`, it tells you whether earlier ones do.